**Q: Is there an official list of skill designs I have to follow when building skills for Claude?**

There is a list, but it isn't mandatory. Chapter 06, "Patterns and troubleshooting," of Anthropic's "The Complete Guide to Building Skills for Claude" describes five patterns:

1. Sequential workflow orchestration
2. Multi-MCP coordination
3. Iterative refinement
4. Context-aware tool selection
5. Domain-specific intelligence

MCP in the second name refers to the connections through which Claude calls the tools of services such as Figma or Slack. Anthropic says the five patterns emerged from skills created by early adopters and internal teams. In the guide's words, "They represent common approaches we've seen work well, not prescriptive templates."